**Claude is missing in a freshly opened folder**

Aisha, a freelance developer, opens a new client's project folder in VS Code. Claude Code's icon is nowhere to be seen, although she used it in another project an hour earlier.

Workspace trust is one of the checks for a missing Claude icon. The Claude Code VS Code extension doesn't work in VS Code's Restricted Mode, so a folder opened in that mode leaves Aisha without it.

If she trusts the folder, she can change this from the Command Palette. She opens it with `Cmd+Shift+P` on Mac or `Ctrl+Shift+P` on Windows/Linux and runs **Workspaces: Manage Workspace Trust**.

The step applies only if she trusts the folder. As long as the folder stays in Restricted Mode, the extension won't work there.